# Code review: a Claude Code maintenance script for shared machines

This script manages an npm installation of Claude Code for build machines that share network storage.

```bash
# DISABLE_AUTOUPDATER is set for all users
sudo npm install -g @anthropic-ai/claude-code@latest   # first install
npm update -g                                          # weekly upgrade
pgrep claude || rm -rf "$OLD_VERSION_DIR"              # cleanup
```

**First install: remove `sudo`.** `sudo npm install -g` can create permission issues and security risks. It also leaves an installation that Claude Code cannot update automatically, because its self-update runs npm without `sudo`.

**Weekly upgrade: wrong command.** `npm update -g` stays within the semver range from the original install, so it may never reach the newest release. The upgrade command for an npm installation is `npm install -g @anthropic-ai/claude-code@latest`. On this shared storage it should not run over the existing installation, though, since an in-place upgrade deletes the binary that other machines are using. Install the new version next to the old one and move users to it.

**Cleanup: the check proves too little.** `pgrep` finds processes on the machine where the script runs and cannot see sessions on the other machines. Delete an old Claude Code version only when no machine can still be running it.

**Comment line: incomplete protection.** With only `DISABLE_AUTOUPDATER` set, anyone can still run `claude update` or `claude install`. Set `DISABLE_UPDATES` and let this tooling be the way new versions arrive.

Verdict: changes requested on all four lines.